**Do the Claude Enterprise user-management calls have their own error format? I already parse errors from the regular Claude API and would like to reuse that code.**

You can reuse it. The Admin API endpoints that manage people in a Claude Enterprise (claude.ai) organization, covering members, invites, groups and custom roles, return errors in the standard Claude API error response shape. No separate parser is needed.

What your code should add is handling for the situations that are particular to these endpoints. For example, trying to assign an administrative role such as `owner` returns 400, creating an invite when no purchased seat is free returns 400, and going over a rate limit returns 429 Too Many Requests.